A cataloging helper for public libraries logs a permission failure whenever it tries to charge a library system for Claude usage. The response has no specific code, and the developer needs to know whether to change the code or look at the company's account.

Either may be needed. With linked billing, the Claude Platform OAuth beta that lets a customer's Claude organization pay for your Claude API requests, a `403 permission_error` with no error code has these causes:

- **Credential:** a customer's access token went to an endpoint that doesn't take it, such as Message Batches. Send the request as your app's operator service account.
- **Account:** Anthropic doesn't bill your organization directly, so it can't bill customers on your behalf. Bill them from an organization that pays Anthropic directly.

The same error appears when an organization limited to billing customers creates a batch.